Claude Opus 4.8 shares its effort guidance with Claude Opus 4.7. Effort is the Claude API parameter that trades response thoroughness against token efficiency. On Claude Opus 4.8, `xhigh` is where coding and agentic use cases start, and `high` covers most other intelligence-sensitive workloads. The two lower levels, `medium` and `low`, come with a condition: first measure on your evals that the lower level holds quality.